A front-end developer is building a live activity feed for a research agent. Messages from the main agent and from its helpers arrive in one stream, and he wants to indent the helpers' activity. So far he has been guessing from the message text.

The Claude Agent SDK marks these messages for him. A subagent is a separate agent instance that the main agent spawns, and messages from within a subagent's context include a `parent_tool_use_id` field. Checking that field tells code that a streamed message originates inside a subagent's execution. In Python, inside the loop over `query()` messages:

```python
if hasattr(message, "parent_tool_use_id") and message.parent_tool_use_id:
    print("  (running inside subagent)")
```

In TypeScript, with `const msg = message as any`, the same test is `if (msg.parent_tool_use_id)`.